**Getting a quick SEO score for an HTML page**

When the goal is a fast, scored look at how an HTML page fares on search engine optimization (SEO), the SearchFit SEO plugin in the Claude plugin marketplace has a command for it. Its listing says that the evaluation works on any HTML page and describes it as quick. The command is `/seo-check`:

```
/seo-check
```